The IT portal of a veterinary clinic group shows why a Claude plugin was flagged by its content scan. It calls the Plugins API over plain HTTP and maps each reason code to a readable label. After a developer deleted an old beta header, the labels went blank.

Removing the header was allowed. The Plugins API left beta on December 14, 2026, and `ce-plugins-2026-09-01` stopped being required. A request without that header follows two rules, though. It must include a valid `anthropic-version` header. Its response also writes `content_scan.reason` values with underscores where the beta used hyphens, so `credential-exposure` arrives as `credential_exposure`.

The fix is to confirm that `anthropic-version` is on every request and to rename the keys in the label table:

```python
LABELS = {"credential_exposure": "Credentials exposed"}
```

Every other hyphenated reason in the table needs the same edit.